**Five minutes is too long for my users to stare at a stalled Claude stream. Can PHP bail out sooner?**

It can. Five minutes is only the default in the Anthropic PHP SDK: a stream that has started fails after that long with no data. The `streamIdleTimeout` request option changes the limit, and its value is in seconds. You set it through `RequestOptions::with(...)`, either on the client or per request, in the same way as `timeout`:

```php
use Anthropic\Messages\Model;
use Anthropic\RequestOptions;

// All requests
$client = new Client(requestOptions: RequestOptions::with(streamIdleTimeout: 60));

// One request
$stream = $client->messages->createStream(
    maxTokens: 1024,
    messages: [['role' => 'user', 'content' => 'Hello, Claude']],
    model: Model::CLAUDE_OPUS_5_6,
    requestOptions: RequestOptions::with(streamIdleTimeout: 30),
);
```

This limit is distinct from the 10-minute default timeout, which applies to non-streaming requests.